**Go clients behind a gateway that reads `X-Api-Key`**

A Go program that reaches the Claude API through a gateway expecting `X-Api-Key` can supply that header itself after upgrading to the Anthropic Go SDK release for API version `2026-10-21`. Adding it isn't the whole job, because a key picked up from the `ANTHROPIC_API_KEY` environment variable would also leave as a bearer token. Passing two options to `anthropic.NewClient` covers both parts: `option.WithHeader` adds the wanted header, and `option.WithHeaderDel` removes `Authorization`.

```go
client := anthropic.NewClient(
	option.WithHeader("X-Api-Key", apiKey),
	option.WithHeaderDel("Authorization"),
)
```